**Q: Can permission prompts and the model picker in Claude Code be answered with the mouse?**

Yes, when fullscreen rendering (a research preview, enabled with `/tui fullscreen`) is active in the Claude Code CLI. Behavior depends on the type of menu.

In a select menu, such as `/model` or a permission prompt, clicking an option chooses it. Should a click fail to choose the option, click again or fall back to the keyboard.

A multi-select menu works in two steps. Each click on an option toggles it, and nothing is confirmed until you click the submit button. When the menu has a free-text row, click that row to type your own answer.